**I'm new to coding with AI, and a friend told me you still have to watch it closely, particularly on important projects. Does Anthropic's 2026 Agentic Coding Trends Report agree with that?**

Yes, your friend's view matches the report. Anthropic's 2026 Agentic Coding Trends Report says the research is clear on two points. AI is a constant collaborator, and using it effectively requires active supervision and validation. The report singles out high-stakes work as the place where that supervision and validation are especially needed. So the report describes AI as an ever-present working partner whose output people actively check, with particular care when a lot is riding on the result.